**Letting auto mode's server review through a proxy or gateway**

Any proxy or gateway used by self-hosted runners has to pass auto mode's server review through before a temporary Claude Code setting is taken off those runners. This applies when the runners host PR Steward, which commits to pull requests to address review feedback and failing checks, and carry the value `0` in that variable. Confirm the proxy or gateway first; once the review gets through, delete the variable, whose name is `CLAUDE_CODE_AUTO_MODE_SERVER`.